**Replying to an unsupported tool request with an error result**

If a `tool_use` block from a subagent named, for instance, `Workflow`, there would be no handler for it, since only `bash` and `report_findings` are implemented at that level. Anthropic's orchestration mode example for the Claude API (Python) keeps the loop alive in that situation. The call is answered with a `tool_result` whose content reads "unknown tool: Workflow" and whose `is_error` is true. This comes from the wildcard arm of the `match block.name` statement in `run_subagent`:

```python
case _:
    output, is_error = f"unknown tool: {block.name}", True
```